**`tool_use` blocks in a refused Claude API response**

A `tool_use` block is a tool call in a Claude Messages API response, and it should not be run when the response was refused. A refusal can come after such a block is already complete. In that case `stop_reason: "refusal"` replaces the `stop_reason: "tool_use"` that the response would otherwise have carried. An abridged example, with the block's other fields omitted:

```json
{
  "content": [{"type": "tool_use"}],
  "stop_reason": "refusal"
}
```

The completeness of the block is not permission to execute it.